**`BetaManagedAgentsAgentEvaluatedPermission::Ask`**

`Ask` in the `evaluated_permission` field of an `AgentToolUse` or `AgentMcpToolUse` event means that the call is paused until it is approved or refused. In Claude Managed Agents (beta), a Rust client replies with `user_tool_confirmation`, giving the call's ID and `BetaManagedAgentsUserToolConfirmationResult::Allow` or `::Deny`. You write `approve`, which asks a person or applies your own rule. An unattended run should deny, and no client should allow every paused call.

```rust
// Event = BetaManagedAgentsStreamSessionEvents, UserEvent = BetaManagedAgentsEventParams
// Permission = BetaManagedAgentsAgentEvaluatedPermission
// Decision = BetaManagedAgentsUserToolConfirmationResult
Event::AgentToolUse(call) if call.evaluated_permission == Some(Permission::Ask) => {
    let decision = if approve(&call.name, &call.input) { Decision::Allow } else { Decision::Deny };
    let reply = UserEvent::user_tool_confirmation(&call.id, decision);
    events.send(EventSendParams::builder().session_id(&session.id).events([reply]).build()).await?;
}
```